Step 2 of the tax-prep skill in Anthropic's small-business plugin runs the tax-season-organizer skill using only the reconciled figures from Step 1, the book-closing step. On the quarterly path, closed-books YTD net income goes in, and an estimated-payment breakdown with due date and full assumptions table comes out. On the 1099 path, reconciled payee-level payment detail becomes a 1099-NEC candidate list with W-9 status and a missing-W-9 action list.